**Q: I'm new to the Brand Voice plugin and a bit wary. As I understand it, running the discovery command writes a guidelines file into my folder straight away. Is that what happens?**

No. With the `/brand-voice:discover-brand` command in Tribe AI's Brand Voice plugin for Claude Cowork, nothing is saved until you explicitly approve it. Before any other action, the command tells Claude to give you a short orientation of 2-3 sentences rather than reciting the full workflow. That orientation explains that the process will search your connected platforms, produce a discovery report, and then, optionally, generate brand guidelines and save them to `.claude/brand-voice-guidelines.md` in the working folder.